**Q: The Code with Claude session "Designing with Claude: from prompt to production" was about a huge design organization adopting AI, right?**

No, the subject was how a small team built a product. The session covered the making of Claude Design, a design tool in which users describe what they want in plain language and, by Anthropic's account, receive production-quality outputs. Anthropic's listing for the session invites viewers to "Learn how a small team built a design tool that ships in your brand, from prompt to production." So the story is about building a tool that carries work from a written prompt through to production in the user's own brand. The session's page on claude.com offers a recording to watch.